Three engineers share a customer-onboarding assistant for a payroll product. Each edits its prompt through ad hoc scripts, and nobody can say who changed what last Tuesday. For Claude Managed Agents, the recommended approach is to define agents and environments as version-controlled files and sync them with the `ant` CLI. An agent is the persisted configuration of model, system prompt and tools, and an environment is the template for provisioning the container where tools execute. Both are relatively static, which makes them a good match for files in a repository. The team commits the definitions and then syncs them with:

```
ant apply
```

That sync can be run by hand or from CI, so they can begin at a laptop and later move the step into their pipeline. Prompt changes now show up in the repository's history.